# Decision guide: direct delegation or a workflow run for a large batch

Suppose an agent built on Claude Managed Agents (beta, header `managed-agents-2026-04-01`) must summarize 400 product manuals. It can spread the work in two ways. The coordinator agent can delegate to subagents itself, each in its own child thread, which is a context-isolated event stream. Or the agent can start a dynamic workflow run, which creates its own threads and handles work with many pieces better than a roster of agents does.

| Question | Direct delegation | Workflow run |
|---|---|---|
| Thread cap | 25 child threads per session | Exempt from the 25 |
| Idle threads | Count until archived | Not counted toward the 25 |
| Threads working at once | Within the 25 | 64 per run today |
| Threads over time | Archiving frees room | 1,000 over the run's life |

**A handful of pieces** fits direct delegation. Advisor threads don't use up any of the 25 places.

**Hundreds of pieces** fits a run. With 64 threads busy, the run creates no more until one finishes, so 400 manuals are not all read at the same moment. The API doesn't promise the figure of 64.

**Thousands of pieces, one thread each,** risks the lifetime thread limit. A run that goes over the server's limit ends with `result.error.type: "thread_limit_error"`. The count can still pass 1,000, so that number is not a hard ceiling.

**Several batches** can use several runs. A session has no limit on runs over its life, but by default only 10 can be open at once, and idle runs count. At that limit the next start is refused: the agent's tool call gets an error, no run is created, and a `workflow_run.error` event arrives with `workflow_run_id: null` and `error.type: "max_workflow_runs_error"`.